The address mcp.paidsync.ai is where a Claude plugin's bundled connector connects when its skills work live with Google Analytics 4 (GA4) data instead of exported files. That connector appears under the name Paidsync among the items included with the plugin, alongside six GA4 skills. The plugin in question is Google Analytics Skills by PaidSync.ai, which is listed in the Claude marketplace.